**Cleaning up a messy file share**

Picture thousands of disorganized files that need sorting against a target directory structure spec. Each should go to its project folder, duplicates and zero-byte files should be archived, and whatever can't be placed with confidence should be flagged. The job can take minutes, and a dashboard can show the activity live as it happens. This long-running, file-touching, "go organize this for me" work is what a managed agent on Claude Platform is suited to, with Anthropic running the loop and the app streaming the session's events.